To label each turn of a conversation as "text" or "image", a photo-critique site written in TypeScript reasons like this: if the message body isn't a string, it must be a list of blocks.

With beta messages in `@anthropic-ai/sdk` v1, the first major version of the Claude SDK to use API version `2026-10-21`, there is a third case. The `content` of a `BetaMessageParam` can be `undefined`, because it is optional on a beta system message. Asking whether the value is an array covers the string case and the missing case together:

```typescript
// Before
const types =
  typeof message.content === "string" ? [] : message.content.map((block) => block.type);

// After
const types = Array.isArray(message.content) ? message.content.map((block) => block.type) : [];
```

Type annotations need the same care. `BetaMessageParam["content"]` includes `undefined` as well, so a helper that handles only the content of user or assistant messages should be typed with `BetaMessageContentParam`.